**Two prompt additions for a better on-call handoff draft**

Two short additions improve an on-call handoff brief written by Claude Cowork. Adding "list any alert that fired more than 3 times so we can tune it" surfaces the noisy alerts, so the handoff doubles as the alert-hygiene backlog. Adding "for anything still open, link the relevant runbook" puts the fix one click away for the next on-call engineer. Both go into the prompt that asks Cowork for the handoff.